A trainer at an architecture firm is preparing a session on how staff share drawings and briefs with Claude. He expects someone to ask where in the app an upload might be screened by the firm's own system, and he wants an accurate answer.

The relevant feature is file checks for Inference hooks, announced by Anthropic on December 4, 2026, in beta on Claude Enterprise. File checks cover files uploaded in two places in claude.ai: chats and classic projects. For an upload in either place, the organization's endpoint, meaning the service that decides on the firm's behalf, can allow or deny the file before Claude stores it. The trainer can tell staff that a brief uploaded in a chat and a drawing uploaded in a classic project both fall within that coverage. This applies only once an Owner has turned file checks on, since they are off by default.